Your bucket is where you confirm a whole-application setup for Enterprise Frontier Safeguards (EFS) on Claude Platform, the setup in which one user profile covers the application. Send test requests, then check that new objects appear in it. The timing has two bounds: run the test after the user profile is approved, and finish it before real traffic starts.